To drop to standard speed partway through a Claude Code turn, you don't have to wait for Claude to finish. Disabling fast mode, the high-speed and higher-cost configuration, with `/fast` applies at the next model request for the turn in progress, for subagents that are running and for in-process teammates. Versions earlier than v2.1.354 behaved differently, as the active turn and its subagents could run to completion in fast mode.